**I print `message.text()` in my Rust app and get Claude's answer, which is great, but how do I get at the other parts of the reply, like the thinking?**

`text()` in the Anthropic Rust SDK (in beta) gives you the reply's text. A reply is made of content blocks, stored in `message.content`, and anything other than text is read by iterating over them and matching on the `ContentBlock` variant:

```rust
let message = client.messages().create(params).await?;
for block in &message.content {
    match block {
        ContentBlock::Thinking(block) => println!("Thinking: {}", block.thinking),
        ContentBlock::Text(block) => println!("{}", block.text),
        _ => {}
    }
}
```

A thinking block holds its content in the `thinking` field, and a text block in the `text` field. The final `_ => {}` arm ignores every block type that you haven't handled.